Porting code that sets up cross-session memory for Claude Managed Agents from one SDK language to another means renaming the creation call, because each SDK names it differently. The object being created, a memory store (public beta), is the same in every case. A Go program uses `client.Beta.MemoryStores.New(ctx, ...)`. In TypeScript the equivalent is `client.beta.memoryStores.create({...})`, and the Python form is `client.beta.memory_stores.create(...)`.